**The sandbox during an agent's work**

The sandbox is the place where a Claude Managed Agents (beta) agent carries out file writes, bash commands and other tool calls. Web search and web fetch are the exceptions, since both run outside it. If the environment uses `limited` networking, its `allowed_hosts` list still applies to those two tools, and with no hosts listed they return no pages or search results. As the work proceeds, the application gets real-time updates in the form of streamed events.